**Q: In the Multi-Agent Research System demo, doesn't the main agent do the web searching and write the report itself?**

It doesn't. In the `research-agent` demo from `anthropics/claude-agent-sdk-demos`, the main agent is called the Lead Agent, and its tool is `Task`. It uses `Task` to spawn subagents, the specialized helpers that carry out parts of the job. The Lead Agent's purpose is to coordinate the research and delegate the work. Web searching belongs to the Researcher subagents, which have `WebSearch` and `Write`. Charts come from the Data Analyst, and the PDF comes from the Report Writer. When you ask about a topic, the Lead Agent splits it into 2-4 subtopics and then spawns those subagents to handle the work.